Faster discovery of aligned funders, meaning funders that back causes like a nonprofit's own, is the benefit that one Claude marketplace plugin claims for nonprofit leaders. Its listing ties that benefit to real data on who funds such causes. The plugin making this claim is Kindora Funder Discovery, which brings funder research into Claude.